The variance-analysis skill belongs to the finance plugin in Anthropic's GitHub repository anthropics/knowledge-work-plugins. It breaks a financial variance, meaning the gap between an actual figure and a comparison figure, into its drivers, then adds narrative explanations and waterfall analysis. Its description lists four uses: budget vs. actual analysis, period-over-period changes, revenue or expense variances, and variance commentary prepared for leadership. The skill's front matter gives the shape of its argument:

```
name: variance-analysis
argument-hint: "<line item> <period> vs <comparison>"
```